**Worked example: answering an incoming email with the AgentMail connector**

Suppose an agent has its own inbox through AgentMail, the Claude marketplace connector that provides email inboxes for AI agents. A supplier has written with a question about a quote and attached a PDF. The agent's job is to answer it.

First the agent locates the conversation. It could call `list_threads` to list threads, which are full email conversations. It could also search, since the connector offers full-text search through `search_threads` for threads and `search_messages` for messages.

Next comes reading. A call to `get_thread` returns the conversation, which lets the agent see what was said earlier along with the newest email.

The PDF is reached through `get_attachment`. AgentMail's connector retrieves attachments by ID, and it extracts text from PDF and DOCX files, so the text of the quote is available to the agent.

To answer, the agent calls `reply_to_message`. If a colleague should see the supplier's email, `forward_message` passes it on. The other message tools are `send_message`, `list_messages` and `update_message`.

Housekeeping closes the sequence. The connector supports labeling and deleting threads, and its two thread tools besides listing and reading are `update_thread` and `delete_thread`.

This read-then-respond pattern is what AgentMail's listing says the product is designed for. It contrasts AgentMail with traditional email APIs built for one-way notifications and describes it as built for two-way conversations, in which an agent reads an incoming thread, understands it and responds in context as a person would.